A repository that the Claude GitHub App can't access never appears in the **Add a repository** dialog of Claude Code's Code Review. After a search by name turns up nothing, the Owner or Claude Ship admin has to grant the app access to that repository. They look at the bottom of the GitHub organization filter menu if other repositories are showing, or for a button in the dialog itself if the list is empty. In both places the label is **Install GitHub App**.